Gross margin is a derived metric that the Claude Haiku 5.5 sub-agent for Q3 FY2023 calculated in the sample output of the Claude Cookbook recipe "Using Haiku as a sub-agent". Working from Apple's quarterly statements, the model showed its work. It stated the formula, gross margin = (total net sales − total cost of sales) / total net sales, and then filled in the quarter's figures in millions of dollars: ($81,797 − $45,384) / $81,797 = 44.5%.